# A Reference Map of the anthropic-sdk-rust Repository

The Anthropic SDK for Rust gives Rust applications access to the Claude API. Its CLAUDE.md describes these paths.

| Path | Role |
|---|---|
| `src/resources/` | One handle per resource, with its methods |
| `src/types/` | Mirror of the resources: each method's params and the models |
| `src/dispatch/` | The one request loop: headers, retries, deadlines, redirects and error mapping |
| `src/transport/` | The seam to the HTTP client and the timer |
| `Cargo.toml`, `Cargo.lock` | Where the version lives |
| `tests/resources` | The only tests that need the mock server |

Every method passes through `src/dispatch/`. The crate builds without reqwest and tokio, and for that reason nothing outside the `reqwest` and `rt-tokio` features names them. The scripts `./scripts/lint` and `./scripts/test` also run without the default features, whereas `cargo fmt`, `cargo clippy` and `cargo test`, called directly, serve as the quick check.

Manifest changes take one of two routes. A dependency of generated code is changed in the generator. Other dependencies, along with features and examples, are added to `Cargo.toml` with dependencies sorted by name, after which the contributor runs `./scripts/lock`. The same file's `rust-version` names the oldest compiler, and CI builds with it.

Setting `SKIP_MOCK_TESTS=true` makes the tests in `tests/resources` return at once, so they check nothing in that mode. The rest of `tests/` needs nothing running. Documentation is compiled as well: examples in the README and in doc comments are doc tests.